**From one round trip to a whole desktop task**

A single request gets Claude as far as asking for its first actions, perhaps a screenshot. Progress beyond that depends on your application executing those calls, returning a `tool_result` block for each, and doing so again with whatever Claude asks for next. The stopping condition is a response that contains no calls to the toolset's member tools, the individual actions like `type` or `zoom`. This cycle of running, replying and repeating is the agent loop, which you supply when handling calls to the computer use toolset (`computer_toolset_20260801`) on Claude Platform yourself.